# How to slim down an oversized CLAUDE.md in Claude Code

CLAUDE.md is the file of persistent instructions that Claude Code gives Claude. When a session starts, the managed, user, and project level files are loaded, and that text is carried in every request. The recommended length is under 200 lines. These steps help bring a longer file down.

1. **Find the files that apply.** Claude reads CLAUDE.md files from your working directory and from the directories above it. Nested files below the working directory are discovered as Claude works with files in those folders.

2. **Check nested files for length too.** A per-file size limit applies to a nested CLAUDE.md. When the file exceeds it, Claude receives only the beginning, so instructions near the end do not reach it.

3. **Ask for suggestions.** For a CLAUDE.md that is checked in, this command produces trim proposals:

   ```
   /doctor
   ```

4. **Move reference material into skills.** A skill is a markdown file that loads on demand. It can take either of two forms: reference material, such as an API style guide, or a workflow that you trigger with `/<name>`, such as `/deploy`. A long style guide fits the first form and a deployment checklist fits the second.

5. **Look at the bundled skills before writing your own.** Claude Code includes skills such as `/code-review`, `/batch`, and `/debug`, and you can create your own alongside them.

6. **Leave the always-on rules in place.** A line like "Use pnpm, not npm. Run tests before committing." belongs in CLAUDE.md. The file can say "follow our API conventions" while a skill holds the full guide.